Oluwaseun is extending the token service of a construction planning tool so that contractors' staff connect from Claude with no consent screen. His existing code attaches a refresh token to every response, and he is unsure whether to keep that everywhere or remove it everywhere.

The answer depends on the grant. The new path is Enterprise Managed Auth, available on Claude Team and Enterprise plans, which uses the JWT bearer grant. Claude sends a signed JWT called an identity assertion. The authorization server validates the assertion, finds the user, and returns a standard OAuth token response. That response includes `expires_in` and carries no refresh token. When the access token expires, Claude exchanges a new assertion.

The interactive OAuth flow relies on refresh tokens, so the server keeps issuing them there. Oluwaseun branches on `grant_type` and omits the refresh token only for `urn:ietf:params:oauth:grant-type:jwt-bearer`.